**Rotation and addition: the two kinds of transparency log key change**

Rotation and addition are the two ways the signing keys of the Access Transparency transparency log (beta, Compliance API) change. Rotation is a cutover: starting at some checkpoint, the new key signs new checkpoints and the key it replaces stops doing so. Addition places another key beside the current one. They differ in when the `log_keys` array of `GET /v1/compliance/transparency_log/keys` shows the key. A planned rotation lists the incoming key before its first signature, whereas an added key is listed after it has started signing.